The security calendar at a beekeeping-supply shop says to rotate the secret for its product Q&A bot every quarter. Since the bot moved to Claude Models on Google Cloud (Anthropic managed), the Claude API run by Anthropic and reached through a Google Cloud project, the developer can find nothing to rotate.

This offering doesn't use API keys. Setup creates an Anthropic organization for the Google Cloud project, and the Claude Console doesn't let you create keys for it. Old values of `ANTHROPIC_API_KEY` or `ANTHROPIC_AUTH_TOKEN` left on the server have no effect on the bot, because the SDK client for this offering ignores both variables.

Each request carries a Google access token instead. By default the SDK client gets it from Application Default Credentials, Google's mechanism for finding credentials in the environment. Who may call the API is decided by IAM roles in Google Cloud.